# Worked example: one sales email, one Zod schema, one typed object

The input is a sentence from a sales inbox, and the goal is four fields that TypeScript code can use directly. JSON outputs, one of the Claude API's two structured outputs features, make Claude reply with JSON that follows a schema. The Claude SDKs let you state that schema as a type native to your language and then build the JSON schema for you. TypeScript uses a Zod schema for this, C# a class or record, Java a class, PHP a `StructuredOutputModel` class, and Go a struct (in beta).

```typescript
import { z } from "zod";
import { zodOutputFormat } from "@anthropic-ai/sdk/helpers/zod";

const ContactInfoSchema = z.object({
  name: z.string(),
  email: z.string(),
  plan_interest: z.string(),
  demo_requested: z.boolean()
});

const client = new Anthropic();

const response = await client.messages.parse({
  model: "claude-opus-5-6",
  max_tokens: 1024,
  messages: [
    {
      role: "user",
      content:
        "Extract the key information from this email: " +
        "John Smith (john@example.com) is interested in our Enterprise plan " +
        "and wants to schedule a demo for next Tuesday at 2pm."
    }
  ],
  output_config: { format: zodOutputFormat(ContactInfoSchema) }
});

console.log(response.parsed_output);
```

Follow the data through the call. On the way out, `zodOutputFormat()`, which comes from `@anthropic-ai/sdk/helpers/zod`, wraps `ContactInfoSchema` and transforms it, and the wrapped value becomes `output_config.format`. On the way back, `client.messages.parse()` checks the reply against the schema and places the result in `parsed_output`.

With `claude-opus-5-6`, the example prints:

```text
{
  name: 'John Smith',
  email: 'john@example.com',
  plan_interest: 'Enterprise',
  demo_requested: true
}
```

Because `parsed_output` is typed to match the Zod schema, `demo_requested` is a boolean and the other three fields are strings. Your code does not have to parse the JSON text itself.